# Seedance 2.0 R2V and its alternatives in QuickDesign's UGC pipeline

The UGC video pipeline of the QuickDesign skill (anthropics/claude-plugins-community) makes talking-avatar videos from short segments, and it defaults to `seedance-2.0-r2v`, Seedance 2.0 reference-to-video. The skill's case for that default is that only this model, among those currently active, combines `@Image1`/`@Image2` labels for identity and setting, `audio_urls` for one voice across segments without text-to-speech chains, integer durations of 4–15s, and a reasonable cost (about 440–520 credits per 11–13s segment with audio).

| Model | When the pipeline uses it | Trade-off or limit |
|---|---|---|
| `sora2-i2v` | The user explicitly wants Sora 2 audio quality for a cinematic single shot of 4, 8 or 12 seconds | Cleaner native mix, but no `audio_urls`, so the voice-continuity strategy changes |
| `seedance-2.0-i2v` | The user explicitly opts in, or `seedance-2.0-r2v` is not in the registry | Never a silent override |
| `kling-2.1-standard` | Tight budget and a simple loop needing no voice or product fidelity | Cheaper, but no `@Image1` references and no `audio_urls`; single segments only |
| `fal-auto-subtitle` | An already-rendered video needs a new caption | Post-processing only |
| `topaz-video-upscale` or `bytedance-video-upscale` | The generated video is too low-resolution | Run after the final concat |

A short script is absent from the table on purpose, because the skill rules out length as grounds for moving to the image-to-video (i2v) variant. From the user's perspective, giving R2V one `--reference-image` is functionally identical to giving i2v an `--image`. R2V also keeps `@Image1`, `--reference-audio` and multiple `--reference-image` inputs available, so the skill calls i2v for a short clip "a downgrade with no upside."